Dmitri is building a marketplace for digital art where some buyers keep their funds on Solana and others use EVM wallets. He wants a button in the browser that moves a buyer's digital dollars from one chain to another, and later a backend job that does the same.

Both are in scope for bridge-stablecoin, a skill in the Circle Skills plugin for Claude. It builds USDC bridging, meaning cross-chain transfers of the USDC stablecoin, for either browser or server. Two routes are named: Circle App Kit, or standalone Bridge Kit and CCTP. For the button, the skill supports EVM and Solana browser wallets, which covers both groups of Dmitri's buyers. It also supports private-key and Circle Wallets adapters, along with bridge events.